`spend_limit_reached` is an error code that the Gateway began returning in Claude Code 2.1.333. It sits in the field `error.details.error_code` of the 429 response, and it is attached when a user has reached their spend limit. The changelog lists the change under its "Gateway" label.

```
error.details.error_code: spend_limit_reached
```